**Q: I did a find-and-replace to `claude-fable-5-2` across all our Python configs. Is that correct for every platform we deploy to?**

For all but one. On every platform except Amazon Bedrock, the model ID for Claude Fable 5.2 is `claude-fable-5-2`, so the update from Claude Fable 5.1 looks like this in Python:

```python
model = "claude-fable-5-1"  # Before
model = "claude-fable-5-2"  # After
```

Amazon Bedrock needs two things checked. You call the model with an inference profile ID, such as `global.anthropic.claude-fable-5-2`, and you send the request to the `bedrock-runtime` endpoint, which is the only Bedrock endpoint that serves Claude Fable 5.2. Review any Bedrock config by hand for both.